# The field is set, yet the API asks for a header

An error from the Claude API that keeps requesting the beta header tells you the header didn't arrive. This can come up while fixing "bound to a different conversation", the 400 for thinking blocks whose earlier content changed. The request body below depends on a beta:

```json
{"thinking": {"type": "adaptive", "block_binding": {"prefix_mismatch_behavior": "drop_block"}}}
```

SDK code has to use the beta Messages method and hand it the beta name, which is `thinking-binding-controls-2026-08-01`.